**Your output doesn't match a teammate's**

Two developers run identical code and compare terminals: the sentences differ, and so does their sequence. Neither difference shows that a setup is broken. Both phrasing and ordering of the agent's messages change between runs of the Python program from the Claude Managed Agents (beta) async tools tutorial, in which a `claude-opus-5-6` agent calls a custom `deploy` tool and is asked for a release note draft while the tool runs.